A bike shop's support bot is getting a packaged set of repair instructions, and the developer has titled it `Claude_Bike_Repair Helper`. That title breaks several rules for uploading it.

The package is a custom Agent Skill for the Claude API, a folder whose `SKILL.md` file carries YAML frontmatter with a `name` and a `description`. The `name` can be at most 64 characters long and may contain only lowercase letters, numbers and hyphens. It can't include XML tags or the reserved words `anthropic` and `claude`. The developer's title has capitals, underscores and a space, and it uses a reserved word. A valid version looks like this:

```yaml
---
name: bike-repair-helper
description: Answers questions about common bicycle repairs.
---
```

A friendlier label can go in the optional `display_name`, which allows up to 255 characters.